The Anthropic webinar "Claude Code Best Practices: Power User Insights from Lightspeed Portfolio Companies" includes live demonstrations of subagents, hooks and advanced workflows. Subagents and hooks appear among the advanced Claude Code techniques that the session covers. Anthropic's description of the webinar says that top technical leaders use what is demonstrated to "10x their productivity," and that figure is Anthropic's claim. The webinar is available on demand.